**Listing Grep and Glob in Claude Code's `--tools` flag does nothing on the native build, right? I tried it a while ago and they were ignored.**

What you saw was the earlier behavior, and it has since changed. Before Claude Code 2.1.162, those names were silently ignored when passed to `--tools` on native builds with embedded search. Version 2.1.162, released June 3, 2026, changed the flag so that explicitly listing Grep or Glob provides the dedicated search tools on those builds. Two conditions define the change: it applies to native builds with embedded search, and the tools are provided when you name them explicitly in `--tools`. Try it again on 2.1.162 or later.